**Q: Does the QuickDesign skill treat "get me ads from X" and "is X in the library?" the same way when the search is empty?**

It treats them differently. Both requests can produce zero results from Spy Brands, QuickDesign's competitor ad library, but the QuickDesign skill in the claude-plugins-community repository has Claude read the intent behind them.

An ad-seeking request, such as "get me ads from X" or "analyze X's ads", can't proceed without the brand. The missing brand is a blocker, so Claude moves on to confirming and adding it.

An exploratory search, such as "is X in the library?" or "do we have X?", calls for a lighter response. Claude reports the miss and offers adding as one option without pushing, because the user wasn't necessarily asking for the data.

One rule covers both: Claude doesn't add the brand without confirmation.